Having once connected a Telegram bot to Claude Code, Dmitri, who maintains a bakery's ordering site, now sets up texting from his iPhone and keeps waiting for a pairing code. None arrives.

Claude Code's iMessage channel doesn't use one. This plugin, which requires macOS and is part of the channels research preview, pushes iMessage texts into a running session. Self-chat bypasses access control with no setup. With Claude Code started as `claude --channels plugin:imessage@claude-plugins-official` and the plugin's MCP server reconnected, Dmitri opens Messages on any device signed into his Apple ID and sends a message to himself. It reaches Claude immediately.

One dialog still needs him at the Mac. The first reply Claude sends triggers a macOS Automation prompt asking if his terminal can control Messages, and he clicks **OK**. The reply text then appears in Messages, while the terminal shows only the tool call and a confirmation.